`check-mail` is a `cma-server` command that sends a test email from a self-hosted Claude Managed Agents server. It takes the settings file path in `-config` and the destination address in `-to`, and it says whether the SMTP server accepted the email. Run it once for each recipient, replacing `user@example.com` with the address. The full path to the binary depends on whether you use Docker Compose or Kubernetes.

```bash
cma-server check-mail -config /etc/cma-server/config.yaml -to user@example.com
```